"It works now" is weak evidence when deciding which Claude API calls may remain in an agent's sandbox. A request can return a normal response and still be affected, for two reasons: many restricted calls are accepted before December 14, 2026, and some of the errors arrive at sandboxes in stages. Both points belong to the Claude API restrictions on `limited` networking cloud sandboxes in Claude Managed Agents (beta). Affected requests, including those that currently succeed, should be relocated outside the sandbox ahead of that date.